Amara sometimes lets the GitHub agent tend her pull requests and sometimes works from Claude Code on her laptop. She has started keeping a second copy of her team's pull request rules in a notes file, worried that the two would otherwise behave differently.

One file serves both. PR Steward, the agent that works on GitHub pull requests, takes its repository-wide rules from `.claude/skills/steward/SKILL.md`. The `/ship` and `/steward` commands in Claude Code read that same file, so Amara can drop her notes copy.

The copy in use can differ. For PR Steward, the file is saved and merged to the default branch. During a watch in Claude Code, Claude follows the copy of `.claude/skills/steward/SKILL.md` in your checkout. If Amara's checkout holds an older or edited version of the file, that version is the one Claude follows during the watch.